**Someone I removed from Claude Enterprise last week is back in the member list. Nobody invited them. How?**

Check whether their identity provider account is still active. When you remove a Claude Enterprise member but leave that account enabled, automatic provisioning can add them back the next time they sign in. If your organization requires single sign-on, disabling the account in the identity provider stops new sign-ins.

A related rule applies when your identity provider manages membership (SCIM): the member can be removed only there. In that setup, the Admin API's `DELETE /v1/organizations/users/{user_id}` returns 400, so the removal has to happen on the identity provider's side.